MCP Apps is the open extension to the Model Context Protocol (MCP) that lets an MCP server bring its own interface into AI applications. Claude's interactive connectors run on it. An app built this way, called an MCP App, is not limited to Claude: it can run in any AI application that supports the extension.